Three clients of a bookkeeping copilot built on the Claude API are about to receive enrollment links, which let them apply to Anthropic for zero data retention (ZDR). The developer wants the cover note to tell each one what to expect.

The first client has an Anthropic organization, so the note should reach an admin of it, because only an admin of the end customer's Anthropic organization can apply. The second has no organization at all and doesn't need to arrange one beforehand: it creates one from the link. The third has already been approved by Anthropic. It links the user profile that the vendor created for it and doesn't apply again.